**For a second summary, do I need to dig up the original messages from before the first one?**

You don't. On-demand compaction in the Claude API (beta, header `compact-2026-09-04`) accepts a history that already begins with a `compaction` block, the signed summary from the earlier round. Send that history with the `compaction` parameter again, here in Python on Claude Opus 5.6:

```python
summary = client.beta.messages.create(
    model="claude-opus-5-6",
    max_tokens=16000,
    betas=["compact-2026-09-04"],
    messages=history,  # starts with the earlier block
    compaction={"type": "summarize"},
)
```

Include your usual system prompt and tools if the conversation has them. The new block covers the old summary and everything after it. Discard the older block afterward: later requests carry exactly one `compaction` block, the newest.